**Where do I find the specific reason a file download failed?**

*My error handler for Claude API file downloads only looks at the HTTP status. Several different problems come back as 400, so how do I tell them apart?*

Read `error.details.error_code` in the response body. The Claude API's Download File endpoint (`GET /v1/files/{file_id}/content`) puts its specific error codes in that field. For example, `file_not_downloadable` and `organization_on_hold` share HTTP status 400, and that field is what separates them. `file_expired` arrives in the same field with HTTP status 404.

Keep a fallback branch in your handler too. Any Claude API method can also return the general HTTP errors, and Download File is no exception, so the endpoint-specific codes are not the only failures you may see.